The `update` skill of the productivity plugin in anthropics/knowledge-work-plugins compares externally fetched tasks against `TASKS.md`, the plugin's task list, and gives Claude an action for each of four cases. An external task missing from `TASKS.md` is offered for adding. One already there, matched by fuzzy title matching that handles minor wording differences, is skipped. A task found only in `TASKS.md` is flagged as potentially stale. A task completed externally but still in the Active section is offered for marking done. Claude presents the diff, and the user decides what to add or complete.